**Offboarding runbook: stopping a departed person's scheduled runs**

*Applies to self-hosted Claude Managed Agents. Perform as an administrator.*

A scheduled deployment starts agent sessions at set times, and it outlives its creator's tenure. When someone leaves or loses their role, their scheduled deployments go on starting sessions in their name. An administrator can read, pause, or archive anyone's scheduled deployment, though updating, unpausing, and running one manually belong to its creator alone. Archiving is the way to stop the runs permanently.

1. Look up the person's subject in your identity provider. The subject is their `sub` claim, unless your server has `subject_claim` set to a different claim.
2. List scheduled deployments, passing the percent-encoded subject in the `created_by_ids[]` query parameter. Send both betas, `managed-agents-2026-04-01` and `self-hosted-2026-12-01`. Without both, the server returns everyone's scheduled deployments.
3. Verify that every result names this person as its creator.
4. Archive each scheduled deployment that the person created.

**If the person also held the server API key**

Replacing the key isn't enough. Scheduled deployments created with the server API key run with an administrator's access, and they keep going after the key is replaced. List them the same way, with `server` as the subject, and review each one.

**If you later restore a backup**

A restore undoes pauses and archives made after the backup was taken. A backup from before the offboarding can therefore bring the departed person's schedules back to life. Pause the restored schedules before you start a server.